The agent loop, the code that calls the model repeatedly to complete a task, is read for latency in a Claude API application with four checks in mind. How many model calls does one task make? What happens in the gaps between those calls? What does the model write, with thinking counted as part of that output? What does the user see while waiting? Answering these from the code costs nothing in API charges.